**Our computer use agent runs on Claude Haiku 4.5 with `computer_20250124`. Does that tool version stay the same on Claude Haiku 5.5, including on Bedrock?**

It changes. For computer use on Claude Haiku 5.5, swap `computer_20250124` for the `computer_toolset_20260801` toolset. The replacement is part of the migration from any earlier Haiku model.

Amazon Bedrock offers one more choice: there, `computer_20251124` works with Claude Haiku 5.5 as well. A Bedrock deployment can therefore pick either `computer_toolset_20260801` or `computer_20251124`. If your code targets another platform, such as the Claude API, move to `computer_toolset_20260801`.